**Q: Claude responds fast. My tools don't. Agent on the Claude API, most of the wait is between model calls. Options?**

Run independent read-only tool calls concurrently, and start each one as it finishes streaming. Cache repeated calls and add timeouts. For a custom tool that takes minutes, use async tools.

Be careful with tools that have side effects or must run in a particular order, such as a write that depends on an earlier lookup. Concurrency is meant for calls that are both independent and read-only, and with async tools those riskier cases call for attention to handling tool output safely. Near-instant tools are the other case to skip, since there is little waiting to remove.